**The `data/` directory and an existing MCP tunnel CA**

`data/` is the directory, inside the deployment directory of a Docker Compose install of a Claude Enterprise MCP tunnel, where the setup component writes its certificate authority (CA) and the proxy's server certificate. If a CA is already there when setup runs again, for example during a domain or ID correction, setup keeps it. A setup-created CA that is revoked on the correct tunnel therefore needs its own replacement step.